**Prompt review: asking Claude Cowork for a prototype**

A designer submitted this draft prompt for Claude Cowork:

```
Make a prototype of our invite flow.
```

**Comment 1: nothing limits the materials.** Restrict Claude to the team's own components so that no UI is invented and everything maps to the real library.

**Comment 2: behavior is missing.** Describe what each interaction should do. Clicking should actually move, because users are testing a flow and not looking at pictures.

**Comment 3: content is unspecified.** Ask for realistic sample content in place of lorem ipsum, so the screens read like the product.

**Comment 4: supply the files.** Put the source files in the working folder that Cowork is pointed at. Tokens and CSS given directly ship into the prototype unchanged.

The suggested prompt follows these principles and names the output file:

```
Build a clickable HTML prototype of the flow in this folder using only components from our design system library. Wire up the navigation, use realistic placeholder data, and write it to prototype/index.html so I can click through in a browser.
```

**Two refinements.** An example you like, dropped into the folder, leads Cowork to match its structure and voice. Adding "flag anything you're not confident about" shows you where to look first during review.

**On the plugin.** The designer noted that their admin manages plugins and the Design plugin is not available yet. That does not block the work. The plugin's `/design-handoff` skill, which generates developer handoff specs from a design, is structured to read a flow description and component library and emit a wired, clickable HTML build, but the prompt above works without it.